An engineering manager at a tutoring company is reviewing a plan for a nightly job that reorganizes each tutoring agent's memory store from the day's sessions. She asks how much warning the team would get before a field is renamed or removed.

The plan relies on the Dreams API in the Claude API, where `POST /v1/dreams` starts a dream, an asynchronous job that reads a memory store and past sessions and writes a reorganized version of the store. The Dreams API is in research preview. Its request and response shapes are volatile and may change without the deprecation period that applies to stable endpoints, so she can't count on that period here. The endpoint is in beta and requires `dreaming-2026-04-21` in the `anthropic-beta` header. She asks the team to keep the request-building and response-parsing code in one small module that is easy to update.